Michael Whittle, Founder and CEO of the sermon-to-content tool Pulpit AI, explained the problem his company addresses in Anthropic's case study: "The average church has about 100 people, with just one pastor and an admin on staff. Pastors spend 30 hours a week preaching to 100 people, but lack the means to extend that message's reach." The case study adds that pastors have limited resources to amplify their content.